**`.mcp.json` in a Claude Code plugin**

The `.mcp.json` file is where a Claude Code plugin configures external tool integration via the Model Context Protocol (MCP). In the template from the example-plugin README in Anthropic's claude-plugins-official repository, each server is keyed by its name and given a `type` and a `url`. The server name and address below are placeholders:

```json
{
  "server-name": {
    "type": "http",
    "url": "https://mcp.example.com/api"
  }
}
```